**Q: I maintain a symlink-heavy tree. My understanding is that srt's Linux `denyRead` globs follow symlinked directories and block the real target, so an alias can't get around the deny. Is that accurate?**

That is accurate, with some limits. Anthropic Sandbox Runtime (srt) descends symlinked directories while expanding `denyRead` globs and puts each mount where the path really is; bubblewrap 0.12 and later refuse to mount on a symlink. An entry reached through a link is therefore denied under every name leading to it. A link pointing back up the tree is not descended and denies its target only when the link itself matches. A link resolving to nothing is skipped. `allowRead` globs differ: they are not expanded through symlinks and match the link itself.